The navigation bar in version 1 of the MCP Inspector appears after you click "Connect" to start the MCP (Model Context Protocol) server. It has sections for Resources, Prompts, Tools and other server capabilities. The MCP Inspector is the browser-based debugger in the Python MCP SDK. Note that `mcp dev` now starts version 2, where a switch on the server's card replaces "Connect".